Authorization server discovery is the part of the Model Context Protocol (MCP) specification, version 2026-07-28, that connects an MCP client to the right authorization server. It covers two things. The first is the set of mechanisms an MCP server uses to advertise its associated authorization servers to clients. The second is the process a client follows to determine the endpoints of those authorization servers and the capabilities they support.